**Two Entra tenants, two issuer records**

An organization running Azure Kubernetes Service (AKS) workloads in two Microsoft Entra tenants cannot cover both with one registration in Anthropic's Workload Identity Federation. The Entra issuer URL contains the tenant ID, and each tenant is registered separately. Since an OIDC discovery document is published at that URL, `jwks` is set to discovery mode. The per-tenant record is called a federation issuer, and for Claude API access from AKS with v2.0 tokens it looks like this:

```json
{
  "name": "azure-prod-tenant",
  "issuer_url": "https://login.microsoftonline.com/<TENANT_ID>/v2.0",
  "jwks": { "type": "discovery" },
  "max_jwt_lifetime_seconds": 7500
}
```